**The fan-out that participants do not write**

From Act 3 onward, the Scorecards tab of the Research Desk app depends on a bounded fan-out being in place. For that reason Anthropic's Research Desk workshop for Claude Managed Agents provides that code in finished form instead of making it one of the seven TODO stubs that participants complete. Participants are told to read it later, when they get to Act 5. The function that holds it is `analyzeMany`.